**Someone asked me for the "headroom" of our Claude API eval. What is that, and why would it decide whether we go ahead?**

Headroom is the eval's ceiling minus its baseline score: the room left for improvement. It is one of two numbers you set beside the noise floor, which is the half-width of the paired-difference 95% CI from the baseline run. The other is the smallest improvement you would actually ship on. The eval is too noisy for the decision if the noise floor is larger than either number. For example, a noise floor of ±14 points with 10 points of headroom fails, however large a gain you were hoping for. State that plainly, with the numbers, before paying for rounds.